**How to start using the Greptile plugin in Claude Code**

Greptile is an AI code review agent, and its plugin on the claude.com marketplace is operated from Claude Code through ordinary natural-language prompts.

**Step 1: Set up a Greptile API key.** This comes first. The prompts below are meant to be tried after the key is in place.

**Step 2: Find your pull requests.** A pull request (PR) is a proposed code change submitted for review. The plugin has tools for listing pull requests and filtering them by repository, branch, author or status. The listing's example prompt is:

```
list my open pull requests
```

**Step 3: Open a detailed review.** The plugin gives access to Greptile's detailed code reviews. The example prompt names a PR by its number:

```
show me the Greptile review for PR #42
```

**Step 4: Search past feedback.** Search covers all Greptile-generated feedback, so a topic can be looked up across reviews:

```
search for comments about error handling
```

**Step 5: Review your current work.** Greptile reviews can be run on the branch you are working on:

```
trigger a new code review on my current branch
```

Apart from review comments, the plugin can also search your organization's knowledge base and coding patterns from the same Claude Code session.